To see the HTTP traffic between the Anthropic CLI (`ant`) and the Claude API, add `--debug`, which writes requests and responses to stderr. That trace can hold secrets. Vault secrets, prompts and uploaded files appear unmasked because bodies are not redacted, and the same is true of response headers. A token passed through `ANTHROPIC_CUSTOM_HEADERS` is visible too, since `ant` hides only a fixed set of request headers (`Authorization`, `X-Api-Key`, `Cookie`, plus a few more). Read through a trace before passing it to anyone else.